**sec-default README: whose environment write is it?**

Per the README of Claude Code's `sec-default` mod, an environment write counts as the organization's only when no person's plugin stands behind it. Three cases make it a person's write: it was made while serving a person's plugin, it was made in a call a person's plugin raised, or it was an organization's write whose value a hook changed before it was made. A plugin built into the CLI counts here as a person's does, with `sec-default` in its seat the exception.